Save refusals on claude.ai's Security posture page are cases where the page will not save an attestation because of the comment attached to it. They are independent of role. A member with **Can manage** through a custom role can be refused, and so can a Primary owner, a member whose custom role has **Owner access**, or an Owner.